**Which Claude models accept `inference_geo`? We run Claude Sonnet 4.6 and Claude Haiku 4.5 side by side.**

Only Claude 4.6 and later models support it, so Sonnet 4.6 accepts it and Haiku 4.5 does not. The parameter selects where inference runs. On a supported model, `inference_geo: "us"` requests US-only inference and multiplies token prices by 1.1 on the Claude API, while `inference_geo: "global"`, the default, keeps standard pricing.

On models earlier than Claude 4.6, the parameter is not silently ignored: a request that includes it returns a 400 error. Leave it out of your Haiku 4.5 calls. Those earlier models always bill at standard prices.